WebFetch, the Claude Code tool for fetching web content, became conditional on organization policy in version 2.1.285 (September 29, 2026). In Team and Enterprise sessions, and in sessions whose sign-in plan Claude Code can't determine, the tool is withheld if the organization policy couldn't be loaded at startup. It stays withheld until that policy loads.